# How to set up multi-image zooming with the Anthropic Python SDK

A zoom tool lets Claude name a region of an image in pixel coordinates and receive it magnified. With several images in the conversation, Claude must know each image's index and size, and your loop must route each call to the right picture. These steps follow the hand-written loop in the Claude Cookbook's zoom tool notebook.

**1. Import the parameter types** from `anthropic.types` if you want typed code:

```python
from anthropic.types import (
    ContentBlockParam,
    ImageBlockParam,
    MessageParam,
    TextBlockParam,
    ToolResultBlockParam,
)
```

**2. Build one user message.** It opens with the question. Each image follows, pre-resized by the notebook's `prepare_image` helper, encoded by `pil_to_base64`, and introduced by a label that states its dimensions. Here `content` is the `list[ContentBlockParam]` that already holds the question.

```python
views = [prepare_image(image) for image in originals]
for i, view in enumerate(views):
    label = f"Image {i}" if len(views) > 1 else "The image"
    content.append({"type": "text", "text": f"\n{label} is {view.width}x{view.height} pixels:"})
    content.append(
        {
            "type": "image",
            "source": {"type": "base64", "media_type": "image/png", "data": pil_to_base64(view)},
        }
    )
```

**3. Close with the coordinate rule.** A last text block says that (0, 0) is the top-left corner, that x grows to the right and y grows downward, and that the zoom tool is for small details such as legends, axis labels and closely spaced values.

**4. Route each call.** The arguments of a `tool_use` block arrive as a dict in `block.input`. Copy them into `inputs` and remove the optional index with `inputs.pop("image_index", 0)`, so that image 0 is the default. When the index is invalid, return the text `Error: image_index N is out of range`, with N replaced by the index. Otherwise call the crop function, `handle_zoom(originals[image_index], views[image_index].size, **inputs)`, which receives the original image together with the size of the resized view.